The hiring-screener skill belongs to Anthropic's small-business plugin, which is published in the GitHub repository anthropics/knowledge-work-plugins. One of its reference files, `gotchas.md`, catalogs failure modes in candidate screening. The file describes them as mistakes that produce "an unfair shortlist, an indefensible one, or a candidate experience that costs the owner their reputation." Each entry explains why the mistake matters and then shows bad handling alongside good handling.